**Parsing a List Organization Rate Limits response**

Code that reads the Claude API's answer to `GET /v1/organizations/rate_limits` deals with two top-level fields: an array called `data` and a cursor called `next_page`. Looping over the array yields one entry per rate-limit group, holding `group`, `limits`, `models`, `id` and a `type` whose value is always `rate_limit`. The name of this entry object is `OrganizationRateLimit`.